MCP server integration in Claude Managed Agents (beta) splits its setup between two objects. The agent declares the MCP server by name and URL and carries no authentication for it. The credentials for that URL are stored in a vault, a separate object that holds credentials, and the session attaches the vault. These Anthropic Java SDK fragments show each half.

```java
// On AgentCreateParams.builder(): declaration only
.addMcpServer(BetaManagedAgentsUrlMcpServerParams.builder()
    .name("github")
    .url("https://api.githubcopilot.com/mcp/")
    .build())

// On SessionCreateParams.builder(): credentials
.addVaultId(vault.id())
```